The Files API stores uploaded files, and Claude API citations reference them in one uniform way. Whether the upload is plain text or a PDF, the `document` block's `source` has `type` set to `"file"` and a `file_id`. The value for `file_id` is the `id` in the upload's response. In this Python snippet, the variable `file_id` already holds that value:

```python
{
    "type": "document",
    "source": {"type": "file", "file_id": file_id},
    "title": "Employee Handbook",
    "citations": {"enabled": True},
}
```